**Computer Use in Claude Desktop on Linux (beta)**

Computer Use is the app and screen control feature of the Claude desktop app, and it isn't available in the Linux beta. The Linux app, which installs on Debian-based distributions such as Ubuntu 22.04 or later and Debian 12 or later, does provide Chat, Cowork (for longer agentic work) and Claude Code. Computer Use is among the items that the Linux beta doesn't have yet.